**Getting past the workspace trust error in CI**

A CI job or script that starts an ultrareview (Claude Code's research preview cloud review) on an untrusted checkout exits with `Error: Workspace not trusted`. The fix is to trust the folder for that single run. Before doing so, make sure you trust its code, since trust lets git and Claude Code run programs listed in the folder's git configuration and project settings. On Claude Code v2.1.309 or later, append the valueless flag `--trust-workspace` after the PR number or base branch:

```bash
claude ultrareview 1234 --trust-workspace
```